**`path` in `input_transformations` versus the error's position**

The `path` of an `input_transformations` entry in a Claude API response counts every message separately. The "bound to a different conversation" 400, on models with preserved thinking such as `claude-opus-5-6`, counts differently: a `role: "system"` message, or a second consecutive message of the same role, is treated as part of the message before it. The position in the error can therefore be lower than the index in your array. When fixing such a history by hand, remove every `thinking` and `redacted_thinking` block.